Stage 3 of the Claude Security plugin's attack-surface-analysis pipeline, the Configuration Interaction Audit, covers how non-default option combinations interact, whereas stage 1 covers what the default configuration reaches. The two stages compose. After the user has applied an opt-in gate from stage 1, the option that the gate adds becomes a dependency for a later run of the stage 3 audit to validate.